The ballot closed on Friday and too few people took part. Olivia, who leads a Model Context Protocol (MCP) working group, now has a stalled proposal and two camps each claiming the outcome favors them.

Escalation, the third and last decision step in an MCP working group, covers this situation. It follows lazy consensus and the formal vote. When a vote fails to resolve the matter, the Lead escalates to Core Maintainers. Three outcomes count as failing to resolve: no quorum (quorum being 50% of active WG Members, the group's sustained contributors), no passage, or a contested result.

Olivia's vote missed quorum, so the next move is hers as Lead. She takes the blocked decision to the Core Maintainers with clear context about the proposal and the vote.